Customers of a tax-planning assistant can change tiers mid-chat: the basic plan runs on `claude-opus-5` and the premium plan on `claude-fable-5-2`. The developer wonders whether the model's earlier reasoning survives an upgrade or a downgrade, and whether either breaks the request.

The answer depends on direction. Reasoning travels in thinking blocks, and Claude Fable 5.2 reads the ones that Claude Opus 5 wrote. A customer who upgrades keeps the earlier reasoning.

A downgrade loses some. Claude Opus 5 can't read Claude Fable 5.2's blocks, so the turns after the switch run without Claude Fable 5.2's reasoning. Nothing fails: the API drops those blocks before the model receives them, the request succeeds, and the dropped blocks aren't billed. The developer doesn't need error handling for this switch, but should expect Claude Opus 5 to continue without that reasoning.